# The doc-coauthoring Skill: Purpose, Triggers and Stages

Anthropic's GitHub repository anthropics/skills holds skills, which are folders of instructions, scripts and resources that Claude loads dynamically for specialized tasks. One of them, defined in `skills/doc-coauthoring/SKILL.md`, is the doc-coauthoring skill. It guides users through a structured workflow for co-authoring documentation, proposals, technical specs, decision docs and similar structured content. The workflow has three aims: to help users transfer context efficiently, to refine content through iteration, and to verify that the doc works for readers.

Three kinds of signal trigger the skill. A user may mention writing documentation, with phrases such as "write a doc", "draft a proposal", "create a spec" or "write up". A user may name a doc type, such as "PRD", "design doc", "decision doc" or "RFC". Finally, a user may simply seem to be starting a substantial writing task.

The skill casts Claude as an active guide through three stages:

1. **Context Gathering.** The user provides all relevant context while Claude asks clarifying questions.
2. **Refinement & Structure.** Each section is built iteratively through brainstorming and editing.
3. **Reader Testing.** A fresh Claude with no context tests the doc, to catch blind spots before others read it.

A trigger leads to an offer, and the user decides what happens next. The skill instructs Claude to explain the three stages and to say that the approach helps ensure the doc works well when others read it, including when they paste it into Claude. Claude is then to ask whether the user wants to try the workflow or prefers to work freeform. A user who declines gets freeform help, and a user who accepts moves into Stage 1.